**The "Apply settings from your organization?" dialog**

**Apply settings from your organization?** is the dialog that Claude Desktop opens when a response from the organization's bootstrap server (its configuration endpoint) first delivers a value that needs user consent. It lists each pending value, and nothing in that response takes effect while it waits. Clicking **Allow** records the approval and applies the whole response. Clicking **Quit**, pressing Esc, or closing the dialog quits the app, and Claude Desktop asks again the next time it opens. The dialog appears by default when `bootstrapUrl` came from a local file or user-scope registry policy.